**How does a deferred server tool differ from a paused script in programmatic tool calling? The responses look alike to me.**

The shape is the same in the Claude Messages API, but the state differs. A waiting server tool, such as a web search Claude called in parallel with your tool, has not started; your results let the API run it.

With programmatic tool calling, code running inside the `code_execution` tool issues the client `tool_use` block, rather than Claude directly. That code is already underway and is paused, and your `tool_result` blocks resume it. The block's `caller` field names the `code_execution` block that made the call.

Your user message is identical in both cases: only `tool_result` blocks. For programmatic tool calling, also pass back the `id` from the response's `container` field.